**Telling Console organizations from claude.ai ones in the organization list**

*I'm writing an enum for `organization_type`. Which values exist, and can I throw an error on anything else?*

Organization records in the Claude Compliance API use three named values:

- `claude_enterprise`: a claude.ai organization on the Enterprise plan
- `claude_team`: a claude.ai organization on the Team plan
- `claude_platform`: a Claude Console organization

The field is `null` for any other kind of organization, for example a claude.ai organization on a different plan. Don't throw on unknown input. Anthropic can add new values, so your parser should handle a value it doesn't recognize the same way it handles `null`.